**If two threads run in parallel, am I charged runtime twice for that stretch?**

No. The runtime cost of a Claude Managed Agents (beta) session is priced on `usage.active_seconds`, the cumulative time during which at least one thread was running. Overlapping activity from concurrent threads counts once. Suppose two threads run during the same 60 seconds: `usage.active_seconds` grows by 60. The session's `stats` object has its own `active_seconds` with another definition, summing each thread's own active time, so the same overlap would add 120 there. When you reason about runtime cost, read the value under `usage`, not the one under `stats`.